A developer who wants to see the full raw data workflow of the Zoom Meeting SDK for Linux, together with PulseAudio setup and Docker multi-distro support, has an official Zoom sample to study. It is written in a traditional C++ style and uses config.txt for its configuration. The Zoom plugin's `meeting-sdk/linux` skill lists it as the Raw Recording Sample, found in the GitHub repository zoom/meetingsdk-linux-raw-recording-sample.